**Decide how to collaborate and what to share before starting**

Two decisions belong ahead of handing any work to an AI: how the collaboration will run, and which data you are comfortable letting it see. The second decision takes the form of rules you set for yourself. This advice comes from AI Fluency for Scientists (beta) on Claude Academy, where it is taught in the first part of the course, titled "Lay the groundwork".